A long turn that pauses for a few minutes with no event explaining why may be moving to a new sandbox. In self-hosted Claude Managed Agents, the replacement typically comes up within about 6 minutes on Kubernetes or about 2 minutes on Docker Compose, and the turn continues there without the client being told. The cause is the 1-hour limit: on both platforms a sandbox stops after roughly an hour, mid-turn or not, and this can't be configured.